`claude-opus-4-6`, `claude-sonnet-4-6`, `claude-opus-4-7`, and `claude-opus-4-8` all think only when a Messages API request sets `thinking`, but they accept different modes.

| Model | Adaptive thinking (`type: adaptive`) | Legacy manual extended thinking (`type: enabled` with `budget_tokens`) |
| --- | --- | --- |
| Claude Opus 4.6 | Accepted | Accepted |
| Claude Sonnet 4.6 | Accepted | Accepted |
| Claude Opus 4.7 | Accepted | 400 error |
| Claude Opus 4.8 | Accepted | 400 error |

With adaptive thinking Claude determines when and how much to think, while the manual mode takes a token target.